**Predict the outcome: a behavior table for a default `AnthropicClient` in C#**

Each row assumes the Anthropic C# SDK calling the Claude API with `AnthropicClient client = new();` and no options changed. Cover the right column and guess first.

| Situation | What the SDK does |
| --- | --- |
| A non-streaming request sets `MaxTokens` to 32,000. | It applies the 10-minute default timeout. |
| A non-streaming request sets `MaxTokens` to 1,024. | It applies a shorter timeout, because the value is under 20,000. The shortest default is 30 seconds. |
| A stream starts, then delivers nothing for 5 minutes. | The stream fails. The option in charge is `StreamIdleTimeout`; `Timeout.InfiniteTimeSpan` removes the limit. |
| The response is 408, 409, 429 or any 5xx, with no `x-should-retry` header. | It retries, as it also does for connection errors and timeouts. |
| The status is not on the retry list, but `x-should-retry` is `true`. | It retries, since the header outranks the status. |
| The status is 409 and `x-should-retry` is `false`. | It doesn't retry. |
| A retryable response includes `retry-after`. | It pauses for that long before the next attempt. |
| A retryable response has no `retry-after`. | It pauses using a short exponential backoff. |
| In a rare case, a response property doesn't match its expected type. | Nothing is thrown on receipt. `AnthropicInvalidDataException` appears only if your code directly accesses that property. |

Two small edits change these outcomes. The request timeout is set by `Timeout`, a different option from the stream idle limit:

```csharp
AnthropicClient client = new() { Timeout = TimeSpan.FromSeconds(42) };
```

To check one whole response as soon as it arrives, with `parameters` as a `MessageCreateParams`:

```csharp
var message = await client.Messages.Create(parameters);
message.Validate();
```